Two services sit behind a wedding planning site. One writes short vendor blurbs with ordinary Claude Messages API calls. The other drafts full day-of schedules and has opted into a beta that lets a single turn stretch over several requests. The developer wants to know which service can be cut short by the API's own time limit, and whether such a job can always be picked up again.

That beta is Resumable Messages, and only requests that enable it can receive the stop reason `server_timeout`. The blurb service will never see that value, so the handler belongs in the schedule service.

Resuming is conditional. The handler treats the response as truncated, then checks the `type` of `stop_details.resumption`. With `available`, it resumes the turn using the token in that object. Every other `type` falls under the Resumable Messages troubleshooting case called "The response has no token."